For the 11:00 – 11:45 workshop slot, the Code w/ Claude 2026 schedule listed a session on building an agent on Anthropic's Managed Agents platform, with Anthropic's Koki Yoshida as its speaker. The format was a workshop, separate from the talks listed for the Founder stage and the Builder stage that day. Its title was "Ship your first Managed Agent".